To catch every approval prompt, the developer of a bike-share rebalancing planner started wiring up a separate watcher for each of eight AI helpers. All the dispatcher's screen needs is who started, who finished, and who is asking permission.

Claude Managed Agents (beta) already gathers that in one place. The session-level event stream at `/v1/sessions/{session_id}/events/stream` is the primary thread, a condensed view of activity across all threads in a multiagent session. It shows when subagents (the helpers) begin and end their work, and it carries blocking events such as tool permission requests. It does not show a subagent's full activity.

The second view is the session thread, in which each agent does its own work. That is the place to examine one specific agent. The dispatcher's screen can read the primary thread alone, and an engineer investigating a strange van route can look at the routing helper's session thread.